**`server.json` and Server Card alignment**

`server.json` is the standardized format that the official MCP Registry uses to describe a Model Context Protocol (MCP) server's identity, packages, runtime configuration and capabilities. The MCP Registry Working Group owns this schema, while the Server Card format belongs to the separate Server Card Working Group. One success criterion in the Registry Working Group's charter is that the two are aligned with no unintentional divergence. The groups coordinate so that Server Card stays a coherent subset of `server.json`.